Resources come first and workspace choices second when you configure Enterprise Frontier Safeguards (EFS, beta) on Claude Platform on AWS, yet you do both in one place. Begin at the organization level by choosing **Organization** at the top of the page and adding your bucket and any key. Next, change to the workspace, select the **Enterprise Frontier Safeguards** card and your storage, attach a key if you have chosen to use one, and save only when everything is set. This all happens on the Data retention page of the Claude Console, `platform.claude.com/data-controls/retention`.